No error warns you when a fallback model can't use the effort or thinking value it was given; the model's own default applies silently. This behavior belongs to the Claude API's server-side fallback beta, which passes refused requests to a different model. So if an answer from the fallback model doesn't match the intended effort or thinking, specify the setting on that model's entry in the `fallbacks` list.